Every morning, a cron job at a ferry timetable assistant reminds a developer to check whether an unused Amazon S3 bucket has changed status in the Claude Console. It never does. The bucket served as customer-owned storage for Enterprise Frontier Safeguards (EFS), a Claude Platform beta, and since leaving its last workspace it has shown **Draining** under **Storage destinations**.

Waiting won't help, because **Draining** doesn't end by itself. To retire the bucket, the developer deletes the storage destination, keeping the bucket and Anthropic's access to it while the status lasts. Access is removed only after the delete finishes or the Anthropic account team says so.

Claude Platform on AWS is the exception. A storage destination that a workspace has used can't be deleted there, so the bucket stays **Draining**, and the plan is to keep it and Anthropic's access.